# Choosing among browser use, computer use, web fetch, and web search

Four Claude Platform tools let Claude work with material beyond the conversation. The right pick depends on what the task touches and who operates the machinery.

**Does Claude need to act inside webpages?** Use the browser use tool. It suits tasks that remain within webpages and involve doing things there, such as clicking a link. It is also the fit for pages whose content gets built by JavaScript. Your application supplies and runs the browser.

**Does the task reach across a whole desktop?** Use the computer use tool. It relies only on screenshots and coordinates, whereas the browser use tool additionally gives Claude a page's accessibility tree, elements, forms, and tabs.

**Is it enough to read a page you can point Claude to, or to find sources on the web?** The web fetch tool and the web search tool are the lighter options. Both are server tools, meaning the API runs them for you, so you have no browser to operate.

Two further points affect a decision in favor of browser use. First, it isn't currently available in Claude Managed Agents, so a design built on that product can't include it at present. Second, Claude is reading and acting on live webpages. Anything a page supplies has to be treated as untrusted input, and the actions Claude takes there can have real effects.